**`onUserVideoStatusChanged` in the Zoom Video SDK for Windows**

`onUserVideoStatusChanged` is the callback in which an app should subscribe to a user's video with the Zoom Video SDK for Windows, according to the Zoom plugin's `video-sdk/windows` skill. The skill warns against subscribing in `onUserJoin`, because video may not be ready at the moment the user joins; the app should wait for the video status change instead. Subscribing in `onUserVideoStatusChanged` is also the fix the skill gives when video subscription returns error 2.